After finishing work in Organization settings, a person on a Claude Team or Enterprise plan will often want to get back to Claude itself. With the new menu, the place to check is the very bottom, beneath the sections. If the option labeled "Back to app" is shown there, choosing it takes them out of the settings area and into Claude again.